In March 2027, an Owner at a publishing house decides to let editors and developers use shared add-ons with Claude. She still doesn't want outside vendors' connected services to supply instructions to Claude Code, and she assumes that one switch has nothing to do with the other.

The two settings are linked. **Plugins and skills** is the organization setting she is about to enable. **Skills over MCP** controls whether Team or Enterprise members who sign in with `/login` get skills from connectors, which use the Model Context Protocol (MCP). When an organization turns on **Plugins and skills** after January 21, 2027, **Skills over MCP** can turn on too.

After enabling **Plugins and skills**, she opens **Organization settings > Connectors** and confirms that **Skills over MCP** is still off.